**Q: How did Claude compare on instruction-following in Gambit Robotics' testing?**

Anthropic's case study on Gambit Robotics reports that Claude followed 10–15% more prompt rules than the other models Gambit tested, while keeping response times fast. Prompt rules are the instructions written into the prompt for the model to obey. For Gambit's real-time cooking device, the difference meant fewer hallucinated steps, more consistent output and less manual correction. The figure comes from Gambit's own comparison for its product, and the case study names neither the Claude version nor the other models involved.